**Q: Honestly, I'm new to all of this. If I hook Ravio up to Claude, what would I actually be able to do with it?**

Ravio's listing in the Claude marketplace gives four examples of work you can do through the Ravio MCP, its connector between Claude and Ravio's compensation data. You can price a role, find flight risks across a team, model band scenarios, or draft an offer letter for your top candidate. Ravio says that all of this can happen in one conversation with Claude. The "bands" are your own salary bands, which the connector makes available to Claude alongside your pay and Ravio's benchmarks. Access requires an Admin, HR, Market Analyst, or Recruiter role on a paid Ravio plan.